Starting or signaling a process in Anthropic's TypeScript SDK is not done with `child_process` or `process.kill` but through `src/internal/secure-process/node.ts`, whose rule keeps a list of its own. File system access likewise avoids `fs` and goes through `src/internal/secure-fs/node.ts`, backed by an eslint rule in `eslint.config.mjs` that names the files still using `fs`. Contributors are warned as well that the caller's event loop is blocked by a `*Sync` call. The anthropic-sdk-typescript repository documents these points in `CLAUDE.md`.